Sixty-two retrieval algorithms look for identical, phonetic, visual, conceptual, and related conflicts when a mark is put through this trademark search. The pool being searched is hundreds of millions of records held in live global trademark registries. Both figures are Haloo's, stated in the Claude marketplace listing for Haloo Trademark Clearance, which connects Claude to the Haloo service.